An aquarium's visitor app gave a guest a strange answer about feeding times, and a staff engineer reaches for the lookup command on her laptop that she has used for months. It fails, although nothing on the laptop has changed.

What changed is the server. The aquarium moved to self-hosted Claude Managed Agents 0.20.0, and with that release the `find-message` command in the old admin CLI fails. The replacement tool is `cma-server-admin`, which ships in the new release's `.tar.gz` archive.

She should take `cma-server-admin` from the extracted 0.20.0 archive and use it in place of the older CLI. Any team upgrading from 0.18.0 or earlier can prepare by finding the scripts and laptops that still carry the old admin CLI and pointing them to the new tool.